**Sandbox boundaries and protected files in Claude Code 2.1.326**

Claude Code, Anthropic's agentic coding tool for the terminal, can run shell commands inside a sandbox that limits what they may touch, and it checks permissions before tools act. Version 2.1.326 tightened both layers.

On macOS, Linux and WSL, sandboxed commands stopped writing to some sensitive home folders by default. Some of those folders can be allowed again through the `sandbox.filesystem.allowWrite` setting, placed in user or managed settings.

A second change concerns commands that are edited during approval. A permission hook or an SDK host can rewrite a command while approving it. From 2.1.326, if the original command was checked as sandboxed, the rewritten one stays in the sandbox too, and the approver can add `dangerouslyDisableSandbox: true`. In the same release, `claude mcp serve` began ignoring `sandbox.excludedCommands`.

Claude Code's own sign-in files gained protection on two paths. Claude's file tools refuse to write to them, with `.credentials.json` as the named example, and the Bash permission check asks before more commands reach them.

Bypass permissions mode also lost some of its reach. Certain tool calls in that mode now ask for approval, or are denied where no one can be asked. The PowerShell tool asks about some more commands even in bypass permissions mode and refuses some of them. Some PowerShell commands that define a function named like a built-in command are refused as well, so that Claude can rename the function.